**When is an empty `attestation` on a Security posture control simply fine?**

In the daily comparison of stored Compliance API activities with the endpoint, a `null` `attestation` is a Match, with nothing to do, when the newest stored activity for the control is `lapsed`. It is also a Match when that activity is `cleared` or when you have stored none, with one exception: `status` `failed` together with a `null` `current_value`, which signals that your store lacks an attestation as Failed.

A `lapsed` activity with Accepted risk (`accepted_risk`) has a second way to match. The endpoint may still show an attestation with the earlier activity's time and a `state` of `check_passing` or `setting_changed`, and that is a Match too.